**`platform_signing_key_created`**

The Claude Compliance API logs `platform_signing_key_created` when a new request-signing key is registered for the organization. The activity appears in `GET /v1/compliance/activities` with four string fields that describe the key:

- `signing_key_id`: the tagged ID of the created signing key
- `algorithm`: the signing algorithm, for example `ecdsa-p256-sha256`
- `key_backing_type`: `IN_MEMORY` or `CLOUD_KMS`
- `status`: the key's initial status, `ACTIVE` or `PENDING`